**Running the MCP Inspector's Apps tab behind a TLS reverse proxy**

Behind a TLS reverse proxy the MCP Inspector page is `https`, while the sandbox for MCP Apps (tools with UI) defaults to plain `http`, so the frame is blocked as mixed content. The fix is to tell the Inspector the public `https://` address that the browser uses for each app listener. Pick origins that differ from the Inspector UI's own, because a matching origin is ignored with a warning. The sandbox's address goes in `MCP_SANDBOX_FULL_ADDRESS`, and the address of the separate app origin listener goes in `MCP_APP_ORIGIN_FULL_ADDRESS`.